**Q: How do I kick off my test suite in a Claude Code cloud session? Is there a config step or special command?**

You ask Claude in your prompt. Claude runs the commands on the cloud session's VM, so a plain request is enough, such as "fix the failing tests in `tests/`" or "run pytest after each change."

Test runners that come with the toolchains pre-installed in Claude Code cloud sessions, like pytest for Python and cargo test for Rust, work without additional setup. If your suite depends on packages that aren't pre-installed, add them through the cloud environment's setup script, which runs before Claude starts working. Should the tests need PostgreSQL or Redis, ask Claude to start them, since both are installed but not running by default.